**Why a Claude Code plugin stays at one commit**

A plugin that remains at a single commit may be following its marketplace. Claude Code 2.1.359, released January 5, 2027, introduced this behavior under three conditions: the plugin is listed with the same git address as its marketplace, the plugin names neither a `sha` nor a `ref`, and the marketplace points at a commit id. The field where the marketplace gives that commit id is its `ref`.